`get_time_off_balances` gives the payroll-prep skill in Anthropic's Small Business plugin the available, accrued, used and pending time per policy in Gusto, which feeds the skill's over-balance check. Policy names need the time-off-policies scope; without it, the skill matches on policy uuid. Other Gusto tools cover further inputs: `list_employees` and its compensations supply roster, rates and classifications, while `list_payrolls` and `get_payroll` supply the last processed run's per-person totals for comparison.